The file `.claude/skills/cookbook-audit/style_guide.md` in the anthropics/claude-cookbooks GitHub repository is the style guide belonging to the cookbook-audit skill. It describes how a cookbook notebook should be organized, dividing it into four parts in this order: Introduction, Prerequisites & Setup, Core Cookbook Sections and Conclusion. The repository that holds it, Claude Cookbooks, provides code and guides meant to help developers build with Claude.